**Anthropic Python SDK 0.9.0: `None` defaults**

Version 0.9.0 of the Anthropic Python SDK (anthropic-sdk-python), released 2024-01-08, added a default value of `None` to nullable response properties. A nullable property is a field on a response object that is allowed to hold no value. Giving those fields `None` as their default was the only feature listed for the release.